`/claude-api prompt-audit` is the one command needed to audit a project's prompts in Claude Code. Start a `claude` session and enter it:

```text
$ claude
> /claude-api prompt-audit
```

The command is part of the Claude API skill, which ships with Claude Code. It reads two things, the prompts and the request code, and reports whatever was written for a different model.